The `reg-gap-analysis` skill in Anthropic's claude-for-legal AI Governance plugin handles uncertain dates differently by audience. If the Role under `## Who's using this` in the plugin's `CLAUDE.md` is Non-lawyer, an uncertain date, deadline, phase-in or threshold is replaced inline with wording like "effective date: confirm with counsel". These items are gathered under a closing heading, "Things I'm not certain about — ask your attorney to confirm before relying on this:", each listing what was said, what is uncertain and why it matters to the gap. Lawyer-role users keep inline `[verify]` tags, which mark citations that should be checked.